Claude Code needs both the right Claude for Government gateway address and a working path to it over HTTPS on port 443. A wrong value in the managed settings key `forceLoginGatewayUrl` breaks the first requirement, and a lost network route breaks the second. The administrator fixes whichever one failed and restarts Claude Code. Either fault can surface as a connection error for the displayed address, one form of which is `Could not resolve gateway host`. Claude Code's availability in Claude for Government is early access.